# Questions and answers: multi-page reports and black boxes in ReportLab

These answers follow Anthropic's `pdf` skill (`skills/pdf/SKILL.md` in anthropics/skills).

**Which library writes a new report?** reportlab is the one assigned to creating PDFs. The skill's other two Python libraries have different jobs: pypdf merges, splits, rotates and reads metadata, while pdfplumber pulls out text and tables.

**How is a report of several pages assembled?** Through `reportlab.platypus`. Content is appended to a `story` list, and a `SimpleDocTemplate` turns that list into the file with `doc.build(story)`:

```python
from reportlab.lib.pagesizes import letter
from reportlab.platypus import SimpleDocTemplate, Paragraph, Spacer, PageBreak
from reportlab.lib.styles import getSampleStyleSheet

doc = SimpleDocTemplate("report.pdf", pagesize=letter)
styles = getSampleStyleSheet()
story = []

story.append(Paragraph("Report Title", styles['Title']))
story.append(Spacer(1, 12))
story.append(PageBreak())
story.append(Paragraph("Page 2", styles['Heading1']))
story.append(Paragraph("Content for page 2", styles['Normal']))

doc.build(story)
```

**Why do solid black boxes appear where exponents or chemical indices should be?** Unicode subscript and superscript characters (₀₁₂₃₄₅₆₇₈₉, ⁰¹²³⁴⁵⁶⁷⁸⁹) have no glyphs in ReportLab's built-in fonts. The skill marks this as important and says never to use those characters in ReportLab PDFs.

**What replaces them?** XML markup tags within `Paragraph` text. The subscript tag is `<sub>` and the superscript tag is `<super>`:

```python
chemical = Paragraph("H<sub>2</sub>O", styles['Normal'])
squared = Paragraph("x<super>2</super> + y<super>2</super>", styles['Normal'])
```

**And if the text is drawn on a canvas?** For canvas-drawn text that is not in a `Paragraph` object, the skill says to change the font size and position manually and still avoid the Unicode characters.